**Q: Log shows `Poll failed` with `rejecting the malformed poll response`. Meaning?**

Your Claude Code self-hosted runner polled for work and got back a response whose body isn't the JSON that the queue is expected to return. One cause is something in the network path answering with its own page, such as an intercepting proxy or a captive portal. If the runner connects through a proxy, configure that proxy to pass responses from `api.anthropic.com` through unaltered. The runner rejects the bad response and retries, and it goes on serving its live sessions; runners before v2.1.246 handled such a response differently. Self-hosted environments, where these runners execute Claude Code cloud sessions inside your network, are in public beta on Team and Enterprise plans.